Each `controls[]` entry in a Security posture results response from Claude Platform's Compliance API describes one security control with nine fields: `id`, `display_name`, `section`, `setting_name`, `status`, `rating`, `current_value`, `desired_state` and `attestation`. Two of them report the outcome. `rating` is the control's result, and `status` is the reason for it, with the rating following from the status. The status `failed_check_accepted_risk`, for example, carries the rating `passed`.